`analyst_note_synthetic.md`, a synthetic demo document in the knowledge wiki example data of anthropics/claude-quickstarts, ends with a warning about profitability metrics for Squarespace. According to the note, neither Consolidated EBITDA on the Credit Agreement definition nor the company's reported adjusted EBITDA is comparable to unlevered free cash flow, which it calls the metric the company's advisors emphasize. It advises that investors "comparing leverage math across sources should check which definition is in play before quoting a multiple."